Panorama, a K-12 education company, chose Claude for two reasons: its performance quality and the security capabilities needed for handling sensitive student information. In Anthropic's case study, John Kennedy (formerly founder and CEO of Mesa, acquired by Panorama in 2023) put it this way: "Claude outperformed alternatives in our internal evaluations while meeting our strict security requirements." The comparison reflects Panorama's own evaluations as Kennedy reported them.